**`org_ban_appeal_submitted` (Claude API compliance activity)**

`org_ban_appeal_submitted` is one of the activity types that the Claude API's `GET /v1/compliance/activities` endpoint returns, under the object name `OrgBanAppealSubmitted`. It records that a member asked Anthropic to review a ban on the organization. The object has an `actor` along with the optional fields `type`, `id`, `created_at`, `organization_id` and `organization_uuid`, of which the last two can be null. Its `type` defaults to `org_ban_appeal_submitted`.